Token IDs are the numbers that identify chunks of text in a language model's vocabulary, and their numerical closeness says nothing about meaning. IDs 9906 and 9907 are merely neighbors in a list. To capture which tokens are similar in meaning, a language model such as Claude needs embeddings, which are multi-dimensional scores assigned to each token.